**Q: Our marketing team keeps all its copy organized in Airtable. I'm new to this, but my understanding is that Claude could pull from that while helping me build something else, like a web page. Have I got that right?**

Yes. The Airtable connector, offered in the Claude marketplace on claude.com, lets you take data stored in Airtable and use it as input to work you are already doing in Claude. Your case is close to the example the connector's own listing gives: "building a landing page using content you've organized in Airtable". In that scenario the landing page is the task under way in the Claude conversation, and the Airtable content is the material that feeds it.